# Decision guide: reading a failed protocol message in a Claude Code agent team

Besides ordinary messages, a Claude Code agent team exchanges structured protocol messages between the lead and its teammates. When Claude Code can't write one to the recipient's inbox, the wording of the error shows what was lost and what state the team is in.

| Error text | What is missing | Consequence |
| :- | :- | :- |
| `Failed to write the <message> to <name>'s inbox — nothing was sent` | A plan approval, plan rejection, shutdown request, or shutdown rejection, named in the error | The recipient received nothing |
| `Failed to write the plan approval request to the lead's inbox — plan not submitted; try again` | The teammate's plan | The teammate remains in plan mode until a resubmission succeeds |
| `The permission request could not be delivered to the team lead (mailbox write failed)` | The teammate's permission request | Nobody approved the tool call |
| `The confirmation could not be written to team-lead's inbox.` | The confirmation of a shutdown approval | The approval took effect and the teammate exits |

The first two rows contain similar names for different messages. A `plan approval request` is the teammate submitting its plan to the lead. A `plan approval` is the lead's decision to approve that plan.

The last row differs from the others in outcome. In the first three, the message did not arrive. In the fourth, the shutdown approval itself worked, and the only thing lost is the confirmation to the lead.